**Decision guide: which part of "Claude Code Advanced Patterns" addresses your problem?**

Anthropic's on-demand webinar "Claude Code Advanced Patterns: Subagents, MCP, and Scaling to Real Codebases" lists four things that viewers will learn. Each one matches a different situation that a team using Claude Code may be in.

**If you are watching over every step of a multi-step job,** the relevant topic is subagents and hooks. The webinar teaches how these two features make Claude Code an orchestrator that runs parallel tasks, enforces guardrails, and chains tool calls without step-by-step supervision from the user.

**If Claude Code needs to reach your team's own systems,** look to the material on MCP integrations, which connect Claude Code to internal tools and services. The webinar pairs this with a build decision: some cases justify a custom tool, others need only a script, and the session covers how to know which is which.

**If your repository is large and messy,** the context strategies apply. They include how to structure CLAUDE.md for a monorepo (one repository containing many projects), how to manage context windows across hundreds of thousands of lines, and how to keep Claude on the task it was given.

**If you want checks to happen before a person looks at the code,** the CI topic fits. CI stands for continuous integration, and the webinar describes where teams are placing Claude Code in those pipelines. Its examples are generating tests, reviewing pull requests (PRs) automatically, and using patterns that catch regressions before any human sees them.